**Q: Preparing a Due Diligence Statement in the EUDR compliance plugin is just a read-only draft, right? No cost, nothing published?**

No. The EUDR compliance plugin, listed in the Claude marketplace for work under the EU Deforestation Regulation (EUDR), carries a warning in its listing that some of its tools do more than read. Preparing a statement is one of those cases. When the plugin prepares the signed Annex II Due Diligence Statement, two things happen: the action spends credits, and it publishes a 7-day share link. Anyone who runs that step to see what the output looks like should expect both effects.